**Q: One of our contractors says Claude for Government won't let him log in from our office. What would he see if our network restriction is the cause?**

If your proxy injects the `Anthropic-Allowed-Tenant-Ids` header, which lists the Claude for Government tenants allowed from your network, and he is signing in to a tenant missing from that list, he gets a refusal page titled **This account isn't permitted from this network**. The page advises him to sign in with an authorized account or to contact his IT administrator. The check runs at sign-in, so the refusal appears at the sign-in screen instead of after authentication completes. Ask him for the page title and which agency's account he was using.